**Worked example: reading two passing verdicts from a RAG evaluation**

Two judge outputs from the Claude Cookbook guide "Retrieval augmented generation" (published July 2, 2024) show what the judge model accepts. In its recorded end-to-end run, Claude 3.5 Sonnet was the judge. It compared each Generated Answer (produced by Claude 3 Haiku from retrieved documentation) with a Correct Answer (the reference) and returned a `<content>` element containing an `<explanation>` and a true-or-false `<is_correct>`.

*Case 1: Claude models on Vertex AI.* The reference said to authenticate with GCP before accessing the models, by running:

```bash
gcloud auth application-default login
```

The Generated Answer gave the same command and added that it authenticates the local environment. The verdict, with the explanation shortened to its opening sentence, was:

```xml
<content>
<explanation>The Generated Answer is correct.</explanation>
<is_correct>true</is_correct>
</content>
```

*Case 2: multi-turn conversations.* According to the reference, Claude's API is stateless, so the complete message history has to travel with each request if context is to survive across turns. The Generated Answer went further and supplied code that appended every new message to a conversation history array and included the whole array in later calls. It also received `<is_correct>true</is_correct>`.

*What the cases share.* Each answer said more than its reference did. The explanations show the two checks that the judge applied: whether anything contradicts the Correct Answer, and whether any critical information from it is missing. When both checks come back clean, added context or a different sentence structure costs nothing, since the grade rests on meaning. The guide warns that a re-run on current models will give different absolute scores than the recorded run.